After an hour discussing organic reaction mechanisms with an AI assistant, Dele felt he had followed every step. The next morning, facing a blank page, he could not draw the first arrow. He had been nodding along while the assistant did the thinking.

Claude Academy's AI Fluency for Students course names the habit Dele was missing: Discernment, one of its 4Ds together with Delegation, Description and Diligence. In a learning context, Discernment means honestly evaluating whether the student is truly learning or just along for the ride. The thing being judged is the student's own learning. Dele can practice it by pausing during a session with Claude or another assistant and asking himself whether he could explain and apply the idea. The course's instruction "Ask me to explain key concepts in my own words" gives him a way to find out.